Seer, Sentry's AI debugging agent, was extended from diagnosis to automated fixing because a diagnosis and a suggested fix still left developers with work to do. They had to context-switch into their codebase, plan the implementation, write the code and open a pull request, and time and momentum were lost in that handoff. Indragie Karunaratne, Sentry's Senior Director of Engineering, AI/ML, put it this way: "Turns out telling developers what's wrong with their code isn't enough: they want you to fix it too."